Six copywriters at a furniture retailer want to try Claude on their desktops for a few weeks. Their administrator, Hana, already has Claude models deployed in Microsoft Foundry and would like the trial running with as little setup as possible.

For Claude Desktop on 3P (third-party) with Microsoft Foundry, API-key authentication is the simplest way to start, and it suits a proof of concept or a single team. Hana places the resource's key in the managed configuration as `inferenceFoundryApiKey`, and no per-device preparation is required.

The trade-off is identity. The key is a long-lived secret distributed in the managed profile and shared by everyone who receives it, so it provides no per-user identity. If the trial grows into a broad rollout where each person should sign in individually, in-app Entra ID sign-in is the approach meant for that scenario.